**Q: Second GCP project needs Claude. Subscribe in Marketplace again?**

No. For Claude Models on Google Cloud (Anthropic managed), the Google Cloud Marketplace subscription is made only once.

The additional project still has to be prepared, though. Open "Set up your account" in the docs and repeat its steps in the new project, beginning at step 2. That part of the docs lists the permissions the setup needs, and an admin is usually the one who carries it out. If one of the steps fails, check the troubleshooting guidance for account setup. Developers who call Claude through the added project need the role `roles/claude.user` on that project.